**Which analyze_* tools ship with the New Relic connector for Claude? Anything for Kafka or traces?**

Both are covered: `analyze_kafka_metrics` is the Kafka tool and `analyze_trace_anomaly` is the one for traces. The New Relic connector for Claude lists ten analysis tools with that prefix:

- `analyze_deployment_impact`
- `analyze_entity_logs`
- `analyze_errors`
- `analyze_github_newrelic_gaps`
- `analyze_golden_metrics`
- `analyze_kafka_metrics`
- `analyze_service_dependencies`
- `analyze_threads`
- `analyze_trace_anomaly`
- `analyze_transactions`

The connector's AI analysis tools require New Relic's Advanced Compute add-on. As with the rest of the connector, access is read-only and limited to the data your New Relic user can reach.